Aisha, who owns a small design agency, has a draft ad seeking a "rockstar" account manager with a bachelor's degree, and it refers to the hire as "he." She wants wording that doesn't shut good people out. The job-post-builder skill in Anthropic's Small Business plugin includes an inclusive language checklist in its Job Post Structure Guide, with four items:

- Avoid "rockstar", "ninja", "guru" and "hustle culture" signals.
- Avoid unnecessary degree requirements if experience is a valid substitute.
- Avoid gendered language.
- Aim for a Flesch-Kincaid grade level, a readability measure, of 10–12.

Checked against this list, Aisha's draft loses "rockstar" and "he." The degree line depends on a condition: it goes if experience is a valid substitute for the degree in this role.